**Q: I keep getting a 404 from the Claude Code `rbac_group_default` managed settings URL. I've checked the path three times and it isn't a typo. What am I missing?**

On this endpoint a `404` can come back even when the URL is correct. `GET /v1/organizations/claude_code/managed_settings/rbac_group_default` belongs to the Claude Code Managed Settings API, which is in beta, and it answers `404` in two situations: the request lacks the beta header, or your organization hasn't been enabled for the beta.

First, add this header, which every request needs:

```bash
-H 'anthropic-beta: ce-claude-code-managed-settings-2026-10-06'
```

If the `404` persists with the header in place, look at whether your organization is enabled for the beta. The API is available to Claude Enterprise organizations only.